**Q: I assume Anthropic employees skip the CLA step on claude-code-playground, since it's their own company's repo. Right?**

No, staff are covered too. Pull requests to the GitHub repository anthropics/claude-code-playground, including those from Anthropic staff, are checked by the CLA Assistant workflow. CLA stands for Contributor License Agreement, and the workflow asks each contributor to sign it. The agreement's text is in the file `CLA.md` in the repository. The same check applies to outsiders: the project is not accepting outside contributions yet, but if the Anthropic DevRel team does accept an outside pull request, the CLA check asks that contributor to sign first.